The `.claude/commands/` directory in the Claude Cookbooks repository stores the definitions of its slash commands (`/link-review`, `/model-check` and `/notebook-review`) for both local and CI use. The commands are automatically available to anyone working in the repository with Claude Code. According to CONTRIBUTING.md, they use "the exact same validation logic" as the CI pipeline, which helps contributors catch issues before pushing.